**Q: Will re-syncing our Git-backed plugin marketplace wipe the per-group settings in Claude Enterprise? And what if a group gets deleted?**

Re-syncing leaves them alone. Group-level overrides persist when you re-sync a GitHub- or GitLab-connected marketplace (GitLab sync is in beta). They even survive a sync that removes the plugin, and they apply again if a plugin with the same name is later added to that marketplace.

Deleting a group is different. When a group is removed, for example from your identity provider, its overrides are removed from every plugin. Its former members fall back to the plugin's org-wide setting, unless another group they belong to has its own override.